**Flat scripts and categorized scripts**

Flat scripts and categorized scripts are two ways to arrange the `scripts/` directory of a Claude Code plugin, described by the plugin-structure skill (plugin-dev plugin, anthropics/claude-plugins-official). The flat pattern puts all scripts in one directory and is recommended for a simple plugin with 5-10 related scripts. The categorized pattern groups scripts by purpose into subdirectories such as `build/`, `test/`, `deploy/` and `utils/`, and is recommended for 10+ scripts, clear categories or reusable utilities.